**Will my code still see the advisor's text after a model upgrade?**

*Our app displays the advice that our Claude Managed Agents agent gets from its advisor. I assumed that text always comes through to the client, so upgrading shouldn't touch it. Right?*

That assumption doesn't hold for every advisor model. In Claude Managed Agents (beta), the advisor is a second model the agent consults, and with some advisor models the agent reads the complete advice while your client receives only a placeholder.

This matters during an upgrade because the agent's model and the advisor's model have to be a valid pair. The new agent model might pair only with an advisor of the placeholder kind. Since your code reads the advice, check how advisor consultations work before changing either the agent's model or the advisor's model.